**Q: If a Tier 1 MCP SDK blows its beta deadline, doesn't the spec release slip or the SDK get demoted?**

Neither follows by default. SDK delays do not postpone the Model Context Protocol specification release, and they do not automatically change an SDK's tier.

What does happen is escalation and reporting. When an SDK misses its beta or stable milestone, the release managers escalate the miss to the Core Maintainers and the SDK Working Group, and they report it in the release guidance. For Tier 1 SDKs, the beta milestone falls 1.5 months before the specification release, and the stable version is due before the specification is published.